**Before I tidy up old dreams in Claude Managed Agents: what exactly does archiving change, and what can I still see later?**

Archiving works on a dream (the research-preview job that rebuilds a memory store) once it is `completed`, `failed` or `canceled`. The Python SDK call is:

```python
client.beta.dreams.archive(dream.id)
```

Two things change: `archived_at` gets set, and default list responses stop including the dream. Its `status` stays whatever it was, so a failed dream still reads `failed`. Anyone with the ID can still fetch it.

Treat the step as one-way, since the API has no unarchive operation. Accidentally running it twice is fine, as archiving an already-archived dream is an idempotent no-op.